Logs from a Python meeting-notes assistant show a loop in one conversation: a short request fails as not found, the whole history is uploaded, and the next turn repeats the pattern.

The assistant uses the SDK thread helper for message threads, the beta Claude API feature in which continue requests send only new messages. On `thread_not_found`, the helper replays the full conversation in a new create request. If the first continue request after that replay returns `thread_not_found` again, the API might be unable to store this conversation. By default, the helper then replays on every turn.

The developer can end the loop by creating the helper with `unsupported_request_behavior` set to `continue_unthreaded`. This option is also what lets the helper proceed after a `thread_unsupported_request` error. With it, a repeated `thread_not_found` right after a replay makes the helper stop using `thread`.